**When to use a Claude Code skill instead of a subagent**

Skills in Claude Code are on-demand instructions that join the existing context of a conversation. They are the better pick than subagents when the goal is to enhance Claude's knowledge for the current task, and when the expertise applies throughout a conversation. Subagents serve a different purpose, since they run delegated work in a separate context isolated from the main conversation.